**What the `claude_code_cost_usage_total` idle-session join returns**

`claude_code_cost_usage_total`, joined on `ccr_session_id` to the idle metric of a Claude Code self-hosted runner (public beta, Team and Enterprise plans), yields one result per session idle for over ten minutes:

```text
sum by (ccr_session_id) (claude_code_cost_usage_total)
and on (ccr_session_id)
label_replace(
  claude_code_self_hosted_runner_session_idle_seconds > 600,
  "ccr_session_id", "cse_$1", "session_id", "session_(.*)"
)
```

Each value is the cost in US dollars that the session's Claude Code process has counted so far. The query works at any runner `--capacity`. Replace `claude_code_cost_usage_total` to join a different Claude Code metric.